**Enterprise Admin Console: two setup fixes**

The **Connection** page of the Enterprise Admin Console, Anthropic's hosted configuration for Claude Desktop 3P, is the first thing to check when a user clicks **Restart** and still gets standard Claude Desktop. Confirm that you saved the page, then ask the user to quit the app, reopen it, and restart when prompted.

The hosts `captcha.claudeusercontent.com`, `hcaptcha.com`, and `*.hcaptcha.com` address a different symptom. Allow them when a message at sign-in says the browser couldn't be verified.